**Q: What do I actually type to get the mcp-tunnels plugin going, and can I pick where the files land?**

The mcp-tunnels plugin provides one documented command, `/create-docker-mcp-tunnel [deployment-dir]`. It drives the MCP tunnels quickstart end to end on your own machine, using Docker Compose with manually supplied credentials, which the plugin's README calls the shortest path for local testing. The directory argument is optional, so both of these forms work:

```
/create-docker-mcp-tunnel
/create-docker-mcp-tunnel ~/work/my-tunnel
```

The second form uses `~/work/my-tunnel` as the deployment directory. The command walks you through the parts that only you can do in the Claude Console and runs everything else for you.